The benchmark sheet for a car-parts compatibility checker has two columns: seconds per task and accuracy. Its developer is about to test the Claude API with thinking turned off and wonders whether anything is missing.

A third column belongs there: output tokens. Turning thinking off removes the thinking tokens, so it usually shortens the task. Some Claude models, however, move their reasoning into the visible reply when thinking is off, so working that used to happen in thinking shows up in the answer that mechanics read. Watching output tokens in both versions shows whether this happens with the model under test.

The accuracy column stays essential, because turning thinking off can cost a large share of quality. Support also varies: some models accept the setting at some effort levels, while others reject it.